**`parent_tool_use_id` in Claude Code `-p` mode**

`parent_tool_use_id` is the property to look for when identifying messages from sub-tasks in Claude Code's `-p` mode, also known as `--print` or print mode. Claude Code began emitting these sub-task messages in `-p` mode with version 1.0.17, which was released on June 9, 2025.